**Q: Can I just click through the whole legal-clinic setup interview?**

Only a small part of it. In the cold-start-interview skill of the legal-clinic plugin (Anthropic's claude-for-legal repository), the role check and the integration check in Part 0, the opening stage, are tap-through. The ethical preconditions and Parts 1–5 need the supervising attorney to type answers or upload files, and that is especially true of Part 4, which collects the seed documents. For a question that takes more than a quick tap, the skill tells Claude to say "This one needs a typed answer — I'll wait" and not to move to the next question until the attorney responds.